**Sign in with your organization** is the option that Claude Desktop offers on its sign-in screen when a device is correctly managed for Claude for Government. On such a device, the screen also hides the claude.ai option. Administrators who have delivered their agency's configuration as device policy can check for both signs on a managed machine. For more detail, the Help menu in Claude Desktop provides a diagnostic report, which shows the configuration that the app loaded.